# Setup checklist: before using the iOS Simulator pane

Work through these checks before you start a Claude Code Desktop session that uses the iOS Simulator pane, the live view of your app in Apple's iOS Simulator.

1. **Confirm eligibility.** The pane is a public beta for macOS on Pro, Max, Ultra, Team, and Enterprise plans. It is unavailable with a third-party provider, and in Enterprise organizations where a HIPAA configuration is enabled.
2. **Check the app version.** You need Claude Desktop v1.24012.0 or later.
3. **Check the operating system.** The Mac must run macOS 15 or later.
4. **Install Xcode with the iOS platform.** The desktop app doesn't include Apple's simulator tooling, and Xcode is what supplies the simulator devices.
5. **Match the Xcode version to your targets.** Xcode 26.x or Xcode 27 is recommended, and the pane works with either one. An iPhone Duo simulator needs Xcode 27.1 or later and has further requirements beyond that version. Apple TV and Apple Vision Pro simulators have additional requirements as well.
6. **See which Xcode is selected.** Run this in Terminal:

   ```bash
   xcode-select -p
   ```

   The output is the Developer folder of the selected install, such as `/Applications/Xcode-26.4.app/Contents/Developer`. On a Mac with several Xcode installs, that is the one the pane uses.
7. **Use a session on your Mac.** Claude can use the pane only from a Claude Desktop session that runs on your Mac, such as a local session.